Finding the Workspaces that have a particular user profile attached is done, in the Anthropic Terraform provider, by filtering the `anthropic_workspaces` data source on profile IDs (`uprof_...`). The argument for this is `user_profile_ids`, a List of String limited to 10 IDs. A Workspace is returned when one of those profiles is attached to it, and `user_profile_ids = []` returns none. Paging has a restriction under this filter: it moves forward with `after_id`, because `before_id` isn't accepted.